A support-desk developer named Diego serves troubleshooting content through a Model Context Protocol (MCP) server. Some items are meant for the person at the keyboard, some for the assistant, and some for both. For the last group he has been sending two copies, each labeled for one reader.

One copy is enough. In the MCP 2026-07-28 schema, the `Annotations` type, a set of optional hints that a client can use in deciding how to use or display objects, has an `audience` field. It describes the intended audience of an object or data, and its type is `Role[]`, an array of `Role` values. Multiple entries indicate content that is useful for several audiences:

```json
{ "audience": ["user", "assistant"] }
```

Diego marks shared items this way and lists a single role on the others. The field itself is optional.